A litigation paralegal checks several court websites by hand every afternoon, afraid of missing a new filing that starts a response clock.

Anthropic's anthropics/claude-for-legal repository has a Claude Managed Agent template named `docket-watcher` that matches the litigation-legal plugin. It watches court dockets (Trellis, CourtListener) for new filings, deadlines and deliverables. To point it at a case, the team sends a steering event, the message that directs the agent, linking the case, the court and the matter:

```
Watch docket <case-id> in <court>, matter <matter-id>
```

Its leaf workers, the subagents that carry out the steps, are docket-reader, deadline-mapper and tracker-writer; tracker-writer alone has the `Write` tool. The firm must adapt the template to its own systems, and a lawyer reviews, verifies and decides on what it reports.